List organization users is the Compliance API endpoint that supplies the user IDs needed to filter the chat list to particular people in a Claude Enterprise organization. Those IDs, such as `user_01WxYzAbCdEfGhJkMnPqRsTu`, go into the `user_ids[]` parameter of List chats. The lookup is a prerequisite only for that filtered case. An organization-wide chat listing has no prerequisite, and the remaining chat, file and project endpoints accept resource IDs directly.